**Compaction on the Claude API: which models, and is it still beta?**

It is a beta feature. Compaction automatically summarizes earlier context on the server when a conversation's input tokens reach the trigger (150K by default), and these models support it:

- Fable 5, 5.1 and 5.2
- Mythos 5, 5.1 and 5.2
- Opus 4.6 and later, for example `claude-opus-5-6`
- Sonnet 4.6 and later

For Opus and Sonnet, then, version 4.6 is the earliest supported. Because of the beta status, TypeScript code calls `client.beta.messages.create` and passes `betas: ["compact-2026-01-12"]`. On every supported model, the `compaction` block that the API returns has to be sent back on subsequent requests.